**We seed Claude's reply with an opening brace to force JSON. Does that survive an upgrade?**

*Old trick, works for us: the last message is an assistant turn we wrote ourselves. What does the migration tool do with it?*

That technique is assistant-message prefill, and `/claude-api migrate` has a step for it called prefill replacement. The subcommand, which belongs to the `claude-api` skill and moves a codebase to a newer Claude model, converts prefill patterns to structured outputs, a Messages API feature. The conversion happens where applicable, so don't assume that every prefill in your code will be rewritten this way. Read the skill's explanation of each edit, then run your integration tests, which its closing checklist typically includes.